`compliance_api_key` is the `type` of every entry in the `api_keys` array that Anthropic's Compliance API returns with an organization's effective settings. An entry describes a Compliance Access Key without exposing it: the secret value is never returned.

```json
{
  "type": "compliance_api_key",
  "id": "apikey_01Hx7k2mP9nQ4rS6tU8vW0xY",
  "name": "Compliance Export Key",
  "scopes": ["read:compliance_activities", "read:compliance_org_data"],
  "is_active": true,
  "created_at": "2026-03-14T09:30:00Z",
  "created_by_id": "user_01Jz3a4bC5dE6fG7hI8jK9lM",
  "expires_at": null
}
```

`created_by_id` is the ID of the user who created the key, or `null`.